The Zoom plugin, a partner-built Claude plugin in the GitHub repository anthropics/knowledge-work-plugins, helps plan, build and debug Zoom integrations. Its video-sdk skill contains a React Native troubleshooting guide titled "Common Issues". The guide addresses seven problem areas: session joins that fail, event callbacks that appear inconsistent, helper methods that return unexpected errors, platform build and runtime problems, Android builds that fail in deep Windows paths, Metro errors resolving `@zoom/react-native-videosdk`, and the React Native CLI failing to detect the Android SDK or adb.